**Claude Code `--resume` works across directories**

`--resume` with a session ID does not have to run from the directory where the conversation began. Claude Code finds the session by its ID in any project on the same machine. These two non-interactive `claude -p` commands can therefore each run from a different directory:

```bash
session_id=$(claude -p "Start a review" --output-format json | jq -r '.session_id')
claude -p "Continue that review" --resume "$session_id"
```